**Briefing: Matt Pocock's Skills for an Engineering Team**

**What it is.** Matt Pocock's Skills is a plugin made up of 21 composable agent skills. Its Claude marketplace listing is at claude.com/marketplace/plugins/mattpocock-skills, and it describes the skills as embedding software engineering discipline into AI-assisted workflows.

**What it claims to change.** According to the listing, the skills enforce structured practices in place of "vibe coding". Thinking is stress-tested in grilling sessions before code is written. Development is test-driven (TDD) and runs in red-green-refactor loops. Code review has two axes. Domain modeling produces a shared vocabulary, and spec/ticket generation converts conversations into actionable work items.

**Problems of intent and language.** For misalignment with an AI agent, the plugin relies on grilling to clarify intent before building. For verbosity, it builds domain language through CONTEXT.md and ADRs (architecture decision records).

**Problems of code and structure.** Where the failure is non-functional code, the plugin's answer is TDD together with structured debugging loops. Where the failure is architectural decay, it offers specs, architecture review and codebase design skills.

**How the two lists overlap.** Several practices also serve as remedies. Grilling answers misalignment, TDD answers non-functional code, and specs are among the answers to architectural decay.